**Auditing `system` and the opening user turn together**

`system` and the first user message both precede every `thinking` block, so a preserved thinking audit checks both for values computed per request. The candidates are date or time, working directory, account or user line, git status, memory or instruction files re-read from disk, feature flags, model or client version strings, and token or turn counters. On Claude API models such as Claude Fable 5.1 and Claude Haiku 5.5, a changed value there is an edit to content already sent.